**Q: Odd one. The skills saved on my machine load in the Claude Code terminal but not in Cowork. Same laptop, same Enterprise account, HIPAA configuration applied. Is something broken?**

That is the expected behavior. Under the HIPAA configuration, the Claude Enterprise setting that brings local-mode Claude Code and Cowork sessions under the Business Associate Agreement (BAA), skills and plugins stored on a member's computer are handled differently by surface.

In the Claude Code terminal and the Code tab of Claude Desktop, they are available unless managed settings turn them off. In Cowork, they are off until an Owner turns on **Skills** in the "Policy" tab of **Organization settings > Plugins & skills**. The BAA doesn't cover them on any of these surfaces, so keep protected health information (PHI) out of them.